**Practicing consulting case interviews with Claude**

Case practice involves two kinds of work. One is mechanical: typing figures into cells and organizing sheets. The other is strategic thinking about what the business in the case should do. Claude can extract data from case materials, build financial models and analyze a learner's work, so it can take over the repetitive data entry and spreadsheet organization while the learner concentrates on strategy. Because Claude can also analyze the finished work, the learner gets feedback along with the practice.

A session begins with two inputs. The first is the practice case study, uploaded to the conversation. The second is a statement of what the learner is working toward, which might be interview prep, skill development or learning proven frameworks.

Of these inputs, the case material is the required context for tailored practice materials. A practice case problem in PDF form is a typical upload. With the file in hand, Claude can analyze the case, locate the relevant data points and build the tools the learner needs to practice effectively.

What Claude produces from the upload is a complete practice environment with two parts:

- **A spreadsheet model**, which holds the data extracted from the case together with analytical frameworks.
- **Structured guidance**, which explains what to analyze and how to approach the recommendation.

The learner then works in the model, follows the guidance and writes a recommendation, which can be shared with Claude for review.